`warn-debug-code` is an example rule in the README of Anthropic's hookify plugin. It triggers on file events (the Edit, Write and MultiEdit tools) and matches common debugging statements. The rule warns but allows: Claude sees the message and can still proceed.

```markdown
---
name: warn-debug-code
enabled: true
event: file
pattern: console\.log\(|debugger;|print\(
action: warn
---

🐛 **Debug code detected**

Remember to remove debugging statements before committing.
```